An operations director at an electronics distributor, Femi, wants an agent to check the product catalog for gaps, but he does not want that agent able to change anything.

Merchkit's listing in the Claude marketplace describes how to set this up. Permissions are scoped at the moment the user connects the Merchkit plugin to Claude, so Femi can grant read-only access to an agent that should only inspect the catalog. The listing makes two further claims about every Merchkit tool. Each one is workspace-scoped, so it operates within the connected workspace. Each one also runs the same validation as the Merchkit API. When Femi connects the plugin for his inspecting agent, he chooses read-only access at that step.